**Q: If my effort system message comes right after the user's newest question, does Claude apply it now or one turn late?**

It applies now. With per-message effort (a beta Claude API feature for select models, header `mid-conversation-output-config-2026-07-01`), the position of the `system` message decides which turn starts the new level. Placed directly after a `user` turn that contains new input, it governs Claude's reply to that very turn.

```json
[
  {"role": "user", "content": "List three names for the project."},
  {"role": "system", "content": [], "output_config": {"effort": "low"}}
]
```

The list of names is produced at `low`. One condition matters: the preceding turn must hold new input. A `user` turn made only of `tool_result` blocks doesn't qualify, and in that case the level waits for the next `user` turn with new input.